Not every AI agent on a team is likely to have the skills and trust needed to propose new work successfully. For that reason, humans at Anthropic pick and state by name the agents allowed to recommend new workstreams on their own initiative. This choice comes once the team's north star (an ambitious, wide-reaching goal set by humans) is written down and shared with the team's agents. The practice is described under Lesson 3 of "Building effective human-agent teams," an Anthropic article dated June 24, 2026.